**Q: I assumed DoorDash only gave Anthropic's tools to a small engineering pilot group. Is that accurate?**

No. According to Anthropic's Office Hours Q&A with DoorDash, in which Claude Code creator Boris Cherny interviewed DoorDash co-founder and CTO Andy Fang, Claude Code runs across the entire company. The same introduction states that all 4,000 DoorDash employees have Cowork. So Anthropic described two company-wide deployments: Claude Code, the coding agent that Fang himself uses to write code, and Cowork, which every one of the 4,000 employees has. Neither was presented as a limited pilot.